**Q: Is there a timeout field for dynamic workflow runs in Claude Managed Agents? A report job of ours normally takes 15 minutes or so.**

You ask for the limit in the agent's `system` prompt. In Claude Managed Agents (beta), a dynamic workflow run is a job in which a workflow written by the agent runs many agents across threads, and its lifetime is 24 hours by default. The agent can set a shorter lifetime when its prompt asks for one:

```text
Give the run a one-hour time limit.
```

Pick a number that is a few times longer than the work should take. One hour suits a 15-minute job, while a 16-minute limit would leave almost no slack. Whatever you request should stay under 24 hours.